`client.beta.organization.workspaces.update` is the Python SDK method that modifies a workspace in the Claude Admin API, and it is also how a customer-managed encryption key (CMEK) external key gets attached. Pass the workspace ID as the first argument and the key's `ekey_...` ID by keyword:

```python
client.beta.organization.workspaces.update("<workspace-id>", external_key_id="ekey_...")
```

The `external_keys` accessor is not used for this step; its methods are `create` and `validate`.